`claude auth login` and `claude auth logout` give two ways to keep a scheduled or CI job running when it uses a developer's Claude Code sign-in to an Enterprise Admin Console organization. The first renews the sign-in: run this again in the job's account about every three weeks.

```
claude auth login
```

The second removes the sign-in: run this in that account, and then run the job with a provider and managed settings on its computer.

```
claude auth logout
```